**Q: After I trimmed `policy.yaml` in the claude-quickstarts `openshell/` demo, the agent can still read, write and grep, but every bash call fails with a permissions error on `/dev/ptmx`. What did I break?**

You removed `/dev/ptmx` and `/dev/pts` from `read_write` in `policy.yaml`, the file that confines the NVIDIA OpenShell sandbox. The worker runs bash on a pseudo-terminal and needs both paths. Without them, each bash call returns this while read, write and grep keep working:

```
bash: start bash pty: open /dev/ptmx: permission denied
```

Put both entries back under `read_write`. Then test with a new session rather than the broken one, because file rules are fixed once a sandbox has started.